Mei is building a settings form in which her teammates configure how Claude drives a remote desktop. She wants the form to offer each optional setting that the API accepts, with the right input type, and nothing made up.

Her team uses the `computer_20251124` computer use tool in Claude's beta Messages API. Beyond the required `type`, `name`, `display_width_px` and `display_height_px`, its definition takes seven optional fields. One is the boolean `enable_zoom`. The remaining six are `allowed_callers` (an array), `cache_control` (which may be null), `defer_loading` (a boolean), `display_number` (a number or null), `input_examples` (an array of maps) and `strict` (a boolean). A JSON definition produced by her form might look like this:

```json
{
  "type": "computer_20251124",
  "name": "computer",
  "display_width_px": 1440,
  "display_height_px": 900,
  "display_number": 1,
  "defer_loading": false,
  "strict": true
}
```

Any optional field that a teammate leaves blank can be omitted.